Immediate auto-disable of a Claude Managed Agents webhook endpoint has two causes. The first is a `3xx` response: redirects are never followed, the endpoint is disabled on the first attempt, and `disabled_reason` becomes `auto-disabled: endpoint URL returned a redirect (3xx)`. The second is a URL that resolves to a non-public IP at connect time, recorded as `auto-disabled: endpoint URL resolved to an invalid address`. Both can be reversed from the Console, but events emitted while the endpoint is disabled are not replayed.